The `ssh.exe` of Git for Windows is an example of an OpenSSH client that isn't Microsoft's, and Claude Desktop 3.6556.1 or later lets an administrator name such a client to make SSH remote session connections from a Windows device. The client has to be named in settings, because placing it first on the `PATH` never lets it make the connection. Name another client only on devices with one user, not on devices that several users share.